`managed-settings.json` is a Claude Code managed settings file that can set the proxy for the agent (the Claude Code engine) in Claude Desktop on 3P, version 1.44121.1 or later. The proxy variables go in its `env` block:

```json
{
  "env": {
    "HTTPS_PROXY": "http://proxy.example.com:8080",
    "NO_PROXY": "localhost,127.0.0.1,::1,.example.corp"
  },
  "parentSettingsBehavior": "merge"
}
```

Include `parentSettingsBehavior` in a device's first managed settings. Without it, they can replace Claude Desktop's policy, including the sandbox. In existing settings, leave that key as it is.